**A committed input file is past the deadline**

Once a file of real requests has been committed as test cases for a Claude app's eval, the moment for asking about data retention and personally identifiable information has already gone by. Both topics have to be settled earlier, ahead of the step that pulls the traffic out of production. They are not optional for inputs of that origin, and an eval builder who skips them has committed the error called ignoring data handling.